**The capacity bar in classic Claude projects**

The capacity bar in a classic Claude project shows the project's total content limit. You may reach this limit before the limits on file count (2000 original-format files) or storage (10GB). It stays the same whichever model you select. On paid plans, a project can usually hold more than Claude's context window, because Claude automatically searches larger projects. The new version of projects has different limits.